**No tool named in the request, yet tools ran**

A user asks a coding agent on `claude-opus-5-6` to create a Python script that generates the first 20 Fibonacci numbers and saves them to `fibonacci.txt`. The request mentions no tool, but the output looks similar to one `write` call and two `bash` calls. The model read the message and determined which tools fit, and Claude Managed Agents (beta) executed each call in the session's sandbox. The stage in which Claude makes those choices is the agent loop, which the platform runs after a user event arrives.